Predicting failures in advance and diagnosing faults in real time while a repair is under way are both possible at the William Grant & Sons distillery. Prediction comes from reading complex plant schematics and tapping into existing sensors, while live diagnosis comes from pairing Claude's multimodal capabilities with the domain expertise of IFS. The product doing this work is Resolve, built by IFS Nexus Black.